An operations manager at a logistics firm has a scattered calendar. Her suppliers send Zoom links, her internal team meets on Google Meet, and one large client insists on Microsoft Teams. She wants to know whether a single recording tool covers all three and whether it has anything to do with Claude, which she already uses for writing.

tl;dv is an AI notetaker and meeting recorder for Google Meet, Zoom and Microsoft Teams, so all three of her platforms are covered. It also appears in the Claude marketplace. The full listing title is "tl;dv - AI Note Taker & Meeting Recorder: Transcripts, Summaries & Meeting Minutes", and its tagline reads "Meeting transcripts, notes & action items in Claude". The listing page has an "Add to Claude" button, and it invites users to ask Claude about any meeting that tl;dv has recorded.